Weeks after a hackathon, the author of a houseplant-care bot lists an old test session and finds every exchange about drooping ferns still there. Since the live typing fragments had vanished, he had assumed that the conversations vanished too.

The bot runs on Claude Managed Agents (beta, header `managed-agents-2026-04-01`). Its preview fragments, called event deltas, live only on the open stream, but sessions are stateful resources, and their transcripts persist until the developer deletes them. Clearing out old test conversations is therefore his job.

Managed Agents, event deltas included, is not eligible for zero data retention (ZDR). The single exception is self-hosted Managed Agents under Legacy ZDR. This data handling applies to three endpoints: `/v1/agents`, `/v1/sessions` and `/v1/environments`. Opting in to previews with `event_deltas[]`, or leaving them off, makes no difference to how long a transcript stays.